Citizens' fundamental rights are at stake in legal work, so keeping AI hallucination to a minimum was crucial for the South Korean company Law&Company. Its approach, as Anthropic's case study describes it, has Claude consult relevant legal data before it answers, through a system of Retrieval Augmented Generation (RAG). Function calling plays a separate part, helping Claude put information in the order a given request calls for. Both techniques are used in SuperLawyer, the company's AI legal assistant.